Seeing the agent chat and Claude's desktop in one browser page means opening http://localhost:8080. Each half can also be reached separately: port 6080 shows just the desktop at http://localhost:6080/vnc.html, and port 8501 shows just the Streamlit app at http://localhost:8501. Someone with a VNC client can make a direct connection through `vnc://localhost:5900`. These addresses work after the container for the Anthropic Computer Use Demo, from anthropics/claude-quickstarts, has been started.